**Q: For a quick grid of numbers on a slide, I assume the Pitch Agent's guidance is fine with a text box lined up with tabs?**

No, it rules that out. The pitch-deck skill's `formatting-standards.md`, part of the Pitch Agent plugin in Anthropic's anthropics/financial-services repository, marks this rule as critical: "Tables must be actual table objects, NOT text with tab spacing." The stated reason is that text with tabs will never align properly and looks unprofessional, so proper table objects should always be created. XML implementation patterns for building such tables are kept in a companion file, `xml-reference.md`.